**Q: Thinking budget rules: which Claude feature do they belong to?**

Extended thinking. On the Claude API, budget rules are part of the extended thinking rules, so Anthropic's extended thinking reference is where to look them up.

Budgets are only one of the topics there. The extended thinking rules also cover model support, meaning which Claude models the feature works with, along with interleaving and turn structure. Caching for extended thinking is addressed there as well. A sensible order is to confirm that your model supports extended thinking, then check your budget against the budget rules, and then review interleaving and turn structure before you write multi-turn code around the feature.